Ten years of rider comments sit in a bike-share operator's database, and a developer has written a template that turns each row into a Claude request. He is about to send everything as one giant job without ever having run the template.

Two habits suit this case on the Message Batches API, which processes Messages requests asynchronously. The first is a dry run: he sends a single request of the same shape through the regular Messages API. That check helps him avoid validation errors before the template is repeated across the whole dataset.

The second is splitting. A very large dataset can be broken into multiple batches to keep it manageable, for example one batch for each year of comments. Each batch is limited to 100,000 requests or 256 MB, whichever is reached first.